**Q: I can't find any certificate renewal happening in our Claude Enterprise MCP tunnel stack. We applied the manifests with `kubectl apply`. Did I miss a step?**

You didn't miss one. All `kubectl apply` installs use the "Your own server certificate" option, and with that option the check for automatic renewal doesn't apply to you.

Two jobs are yours instead. Renew the server certificate before it expires, and replace the certificate authority (CA) of that certificate before the CA expires. You set both dates, so set a reminder for each. The warning on the tunnel's page in claude.ai never covers the server certificate, and letting either credential expire makes requests through the tunnel fail. The connect token needs its own reminder too, and its date is on the tunnel's page.